# Worked example: a refactoring subagent in its own worktree

A developer using Claude Code wants a subagent that renames functions across a repository while she keeps working in her checkout. She writes `.claude/agents/renamer.md`:

```markdown
---
name: renamer
description: Renames functions and updates their call sites
isolation: worktree
background: true
maxTurns: 25
disallowedTools: NotebookEdit
color: orange
---

Rename the requested functions and report every file you changed.
```

`isolation: worktree` runs the subagent in a temporary git worktree. One detail matters to her: by default, that worktree branches from the default branch, not from her session's `HEAD`. Should the subagent change nothing, Claude Code can remove the worktree.

`background: true` goes a step beyond normal behavior. Custom subagents that Claude spawns from the main conversation already begin in the background; this setting holds the subagent there even when Claude asks to wait for it.

`maxTurns: 25` stops the run after 25 agentic turns. If the job is unfinished, Claude Code returns what exists, flagged as partial on v2.1.246 or later, and Claude can resume the subagent to carry on.

`disallowedTools` takes NotebookEdit out of the inherited tools, since she set no `tools` list. It uses the same format as `tools`. She had considered adding `Bash(git push *)`, but an entry carrying a specifier removes the entire tool, and the subagent needs Bash.

`color: orange` makes the subagent easy to spot in the task list and transcript. She could also have chosen `red`, `blue`, `green`, `yellow`, `purple`, `pink` or `cyan`.